**Q: I used Claude while preparing a report and want to tell readers so. Is there guidance on how to word that kind of note?**

Claude Academy has a resource for this called "Writing an AI diligence statement". An AI diligence statement is a disclosure of how AI was used in a piece of work, and the resource helps you create one that is both transparent and specific.

It sits in the "Start here" group of the "Collaborating with AI" collection, which teaches the AI Fluency framework for working with AI safely and effectively. Diligence is one of that framework's four Ds, alongside Delegation, Description, and Discernment. For background on the whole framework, the same group includes "AI Fluency: Framework and foundations".